**Once the SonarQube plugin is set up, do I need to memorize slash commands, or can I just ask Claude in plain English?**

Either approach works with SonarSource's SonarQube plugin from the Claude plugin marketplace. After setup, you can use slash commands, for example this one to check quality gates:

```
/sonarqube:quality-gate
```

You can also interact naturally by typing prompts. SonarSource gives three examples: "analyze my code for issues," "show open SonarQube findings," and "check my coverage." Someone who has just finished a change might type "check my coverage" and then run `/sonarqube:quality-gate`. Both ways of working come after the initial setup, which you start by running `/sonarqube:integrate`.